**Metric specification: monitoring user profile attribution on Amazon Bedrock and Google Cloud**

This specification covers a dashboard for a service that calls Claude on Amazon Bedrock and on Claude Models on Google Cloud (Google managed). Each request carries a user profile ID, the identifier of the profile created for one end customer.

**Accepted: rate of `400` responses on requests with an ID.** A malformed ID produces a `400` on Claude Models on Google Cloud (Google managed), and Amazon Bedrock returns a `400` for one as well on those requests that can carry a user profile ID. A jump after a deployment is a reason to inspect how the service builds the value.

**Accepted: refused requests, grouped by user profile.** Either platform can refuse traffic for a profile under an open restriction or ban, so a cluster of failures for one customer is worth a separate look.

**Rejected: "IDs verified," computed from successful responses.** The proposal was to count each success as a verified ID. Neither platform's successful response establishes that the ID corresponds to one of your user profiles, so the number would be misleading.

**Substitute 1: IDs found in our own records.** Before sending, the service looks up the ID among the user profiles that the company created. An ID that is missing from those records is counted and never sent.

**Substitute 2: requests from linked origins.** Linking connects a cloud account or project to the organization that creates the user profiles. The dashboard compares each request's origin with the list of links: AWS accounts for Amazon Bedrock, Google Cloud projects for Claude Models on Google Cloud (Google managed). The target for IDs sent from an unlinked origin is zero.

Both substitutes rely on data that the company holds, because a response from these platforms can't supply it.